A product manager at a fintech startup receives a review memo whose bottom line reads "Clear to ship." He asks whether that counts as legal sign-off, so that he can release tonight without waiting for anyone.

It does not. The memo came from the launch-review skill in the product-legal plugin of Anthropic's claude-for-legal GitHub repository, and the skill states its limit plainly: "It doesn't approve the launch. It informs the approval." The default memo format does include a call, one of Clear to ship, Ship with conditions, Blocked pending X, or Needs escalation, but that call is input to a decision made by people. This matches the plugin as a whole, where every output is a draft for attorney review and a lawyer reviews, verifies, and decides. The product manager still needs the actual approval before treating the launch as cleared.